**`server.address` on Anthropic SDK request spans**

`server.address` is a string attribute on every OpenTelemetry span that the Anthropic SDK emits for a request, including `anthropic.messages.create` and `anthropic.messages.count_tokens`. It holds the host of the client's base URL, which is `api.anthropic.com` by default. When the application uses a cloud platform's client, the attribute contains that platform's host instead.